"The data looks good" makes a poor line in the scoring document for a Claude Managed Agents (beta) outcome, because vague wording of that kind leads to noisy evaluations of the agent's work. A replacement like "The CSV contains a price column with numeric values" is explicit and can be graded. The wording of every single line matters, since the grader, which evaluates the artifact against the rubric, scores each criterion independently.